**Design note: the second request in a Claude API tool use exchange**

A tool use exchange on the Claude API has a handoff in the middle. Claude asks for a tool call, our server executes the function and returns the output, and Claude closes the exchange with a message that turns the output into a natural reply for the user. This note covers what our Python service puts in the request that returns the output.

**Conversation history.** The request carries the whole conversation, not just the new data. For a question like "Whats the current time?", the `messages` list has three entries:

1. The user's original message.
2. The assistant message containing the tool use block, which is Claude's request to run the function.
3. A user message containing the tool result block, which is our report of the function's output.

The service therefore has to keep the assistant message from the first response so that it can be sent again.

**Tool schema.** The schema that describes the tool goes into `tools` once more, even though we expect a plain answer and no additional call. Entries 2 and 3 both refer to the tool, and Claude needs the schema to make sense of those references.

**The call.**

```python
client.messages.create(
    model=model,
    max_tokens=1000,
    messages=messages,
    tools=[get_current_datetime_schema]
)
```

`get_current_datetime_schema` is the schema for our date and time function. The response to this call is Claude's final message, which incorporates the time that our function supplied and completes the workflow.